Creation, update and archiving each have a timestamp and an actor ID on a Claude API federation issuer, the record of an external OIDC identity provider that an organization trusts. Creation is covered by `created_at` and `created_by_actor_id`, updates by `updated_at` and `updated_by_actor_id`, and archiving by `archived_at` and `archived_by_actor_id`. All six fields belong to the object that the beta Get Federation Issuer endpoint returns, `BetaFederationIssuer`.